`Publish PyPI` is the GitHub action (`publish-pypi.yml`) for releasing the Anthropic SDK for Python to package managers, and it requires an organization or repository secret to be set up. It serves changes that didn't go through the automated release PR pipeline of anthropic-sdk-python, since changes made through that pipeline should publish to PyPI automatically. CONTRIBUTING.md adds a warning: "Don't publish from your own machine." The `bin/publish-pypi` file is only for that workflow, even with a `PYPI_TOKEN` set in the environment.